**Good answers, acceptable cost, nothing to change**

Consider a product that displays only Claude's final replies, gets replies of the quality it wants, and pays a cost it is comfortable with. Such a product has no reason to tune how Claude reasons. Out of the box, a supported model like Claude Opus 5.6 already reasons when a request needs it and returns a response without the reasoning text. That combination is the default behavior of thinking in the Claude API, and here it should stay as is.